**A stretched screenshot and slightly missed clicks**

Forcing a screenshot into dimensions with a different shape distorts its aspect ratio, and that is one reason a Claude computer use agent clicks beside a control instead of on it. Keeping the proportions intact when resizing addresses that cause. Near misses also arise when the target is very small or when downscaling from a 4K+ source has erased detail, in which case a lower-DPI capture or a crop to the relevant region helps. So does letting Claude inspect the area at full resolution, which requires an enabled and implemented `zoom` member.